**Four ways a Claude API call can fail in Python**

A Python call to the Claude API can hit a 404 (a wrong model ID, for example), a 429 that calls for backoff and retry, some other non-2xx status, or a network failure with no response yet received. In that order, the matching clauses name `NotFoundError`, `RateLimitError`, `APIStatusError` and `APIConnectionError`. The third clause can read the status and message from the exception.

```python
try:
    msg = client.messages.create(...)
except anthropic.NotFoundError as e:       # 404
    ...
except anthropic.RateLimitError as e:      # 429
    ...
except anthropic.APIStatusError as e:      # other non-2xx
    print(e.status_code, e.message)
except anthropic.APIConnectionError as e:  # network
    ...
```